A digital world that reacts to the customer's actions, remembers what came before, and continues to evolve, much like stepping into a video game, is one forecast of what brand websites will become. It is set against thirty years in which pages, menus, and journeys designed ahead of time have organized the internet. The prediction belongs to Justin Wexler, President of Netomi, who thinks the idea of a website is itself going to change.